Which note goes with which action? A developer writing a replay viewer for a game testing agent on `claude-sonnet-5-6` must pair each note Claude wrote with the tool call it describes.

Position answers the question. A progress update (beta) is a separate `thinking` block with its own signature. It follows any reasoning block and sits immediately before the `tool_use` or `server_tool_use` block that it introduces:

```json
[
  {"type": "thinking", "thinking": "", "signature": "EqMBCkYICxIM..."},
  {"type": "thinking", "thinking": "Tokens in auth.py last an hour. Checking whether session.py refreshes them.", "signature": "Es8CCkYICxIM..."},
  {"type": "tool_use", "id": "toolu_01A09q90qw90lq917835lq9", "name": "read_file", "input": {"path": "session.py"}}
]
```

With thinking `display: "updates"` and the `thinking-display-updates-2026-08-18` beta, the viewer can attach a `thinking` block that has text to the tool call right after it. Claude can skip any update, so some calls have none.